**Inference hooks: what events exist, and when does the prompt one fire?**

There are three hook events in Inference hooks, the Claude Enterprise feature that asks your organization's AI security server for allow or deny verdicts: `prompt`, `tool_call` and `file`.

The `prompt` event fires a single time for each governed inference request, and it does so before inference begins. It depends on the **Check prompts and tool calls** setting, which is enabled by default.

Of the remaining two, `tool_call` concerns the tools Claude asks to run and additionally needs **Validate tool calls**. The `file` event belongs to file checks, a beta capability, and fires in organizations with **Check files** on.